A team lead knows that twelve files changed, yet the list in Claude Code's changes pane has fewer rows. Permission rules are one explanation. The diff mod, the plugin that provides `/diff`, leaves out files under a `Read` deny rule and counts them as read-denied, as the built-in panel does. Files whose rules can't be checked are left out too, and they are counted as not shown. The lead can look at those two counts to account for files omitted in this way.

A related limit applies to ask, the button that arms a file so that its hunks ride the next prompt as context, once. Ask attaches the files of the repository shown in the pane. For a file that may lie elsewhere, it says that the file can't be attached.